**Why the interviewer skips questions already answered**

A founder telling their story usually answers 2–4 question clusters at once, out of eight in total. For that reason Claude is told to raise only the unanswered ones, to pose a single open-ended question per turn, and to use AskUserQuestion menus with concrete choices for enumerable matters such as sources or schedule time. The opening carries no boundaries block and no process talk, just brief warmth, 2–3 archetype examples and Q1. These rules shape the iterative interview of launch-your-agent, the skill that builds Claude Managed Agents.